# Design Note: Moving a Slow Test Command to Claude Async Tools

**Problem.** Our coding agent goes silent for 4 minutes whenever it runs tests. The Claude API's async tools, on models that support them, let us acknowledge a call immediately and send its output later as a late result.

**Tool choice.** Only a custom tool defined in the request is eligible. Server tools, MCP connector tools, Anthropic-schema client tools and the wait tool are not. We therefore define `run_tests` ourselves.

**Wait limit.** The wait tool lets Claude hold for a result. Its optional `max_wait_seconds` caps one wait and accepts integers from `1` through `86400`. We pick 600 and enforce it in our loop, since the API doesn't.

```json
{ "type": "wait_20261101", "name": "wait", "max_wait_seconds": 600 }
```

**Flow.** The planned run has three `client.messages.create` requests in Python, each listing `run_tests` and the wait tool in `tools` and carrying the full history. The first sends the task and yields a `run_tests` call. The second immediately returns `status: "running"`, after which Claude reports progress and emits a `tool_use` block with `"name": "wait"` and `"input": {}`. We hold that call unanswered while tests run. The third ends with this message, where `toolu_02` is the wait call and `toolu_01` the original call:

```json
{"role": "user", "content": [
  {"type": "tool_result", "tool_use_id": "toolu_02", "content": "A result arrived."},
  {"type": "tool_result", "tool_use_id": "toolu_01",
   "content": "227 passed, 1 failed: test_login"}
]}
```

The final output omits `status`.

**Tokens.** The API attaches short text to running and late results, counted as input tokens, including one or two tokens per output line in a late result. We return a one-line summary and write no code to produce or read that text.